**docx-js or direct XML edits: which branch applies?**

Unpack the file, change its XML directly, validate after each change, and repack once finished. Those four actions are what an example Agent Skill on Claude Platform gives Claude for a .docx file that already exists, under the label "Editing workflow". When there is no document yet, the same Skill prescribes a different route: build it from scratch using the docx-js library and export to .docx format. That route is labeled "Creation workflow". Together the two paths illustrate the conditional workflow pattern, in which a Skill guides Claude through a decision point.